Surf forecasts for a tide-chart app are summarized through Claude Platform on AWS. After a configuration cleanup points the service at a different AWS region's endpoint, it can no longer reach the project space that worked the day before.

That space is a workspace, and two things have to line up for every inference or resource request. First, the request names its target workspace in a header, with an ID made of `wrkspc_` plus an alphanumeric identifier:

```text
anthropic-workspace-id: wrkspc_01AbCdEf23GhIj
```

Second, the request goes to the endpoint of the one AWS region that the workspace is bound to. The app's workspace was created in `us-west-2`, so only the `us-west-2` endpoint can access it. The header was still correct after the cleanup; restoring the `us-west-2` endpoint is what the developer has to do.